Which rates apply when a Claude Sonnet 5 executor (the model doing the task) consults Claude Opus 5.6 through the beta advisor tool in the Claude Messages API? The consultation is charged at Claude Opus 5.6 rates, since advice is priced by the model that gives it. That model is chosen in the `model` field of the `advisor_20260301` tool definition, and it has to be one that pairs validly with the executor.